# Worked example: a graded task with a $5 cap per session

A team using the Claude API's beta Managed Agents wants each session of a deployment to produce a dependency report, have it graded, and stay within a fixed spend. They send this JSON body to `POST /v1/deployments`, with placeholder IDs:

```json
{
  "agent": "AGENT_ID",
  "environment_id": "ENVIRONMENT_ID",
  "name": "Dependency report",
  "initial_events": [
    {
      "type": "user.define_outcome",
      "description": "A markdown report of outdated dependencies.",
      "rubric": {"type": "text", "content": "- Lists every outdated package\n- Gives current and target versions"},
      "max_iterations": 5
    }
  ],
  "budget": {
    "type": "limit",
    "max_list_cost": {"amount": "500", "currency": "USD"}
  }
}
```

The `user.define_outcome` event sets a result for the agent to work toward, and receiving it is what starts the work. Its `description` specifies the task, while its `rubric` explains how the result is graded.

Here the rubric is inline markdown, which the grader reads as freeform text. Inline `content` may run to 262144 characters. The team could also upload the rubric through the Files API and write `{"type": "file", "file_id": "FILE_ID"}`.

Setting `max_iterations` to 5 allows five evaluation-to-revision cycles before giving up. Leaving it out would give 3, and 20 is the highest value allowed.

The `budget` is an enforced ceiling that each session receives a copy of when it is created. Its amount is in cents, so "500" means $5. Spending is measured at list price even if the team has a negotiated discount, which means the cap triggers at or before the actual charge. The deployed agent's model needs a public list price, or the request is rejected.